Comparing Bull, Base and Bear outcomes for a covered company means reading the Scenarios tab of the Task 2 financial model, and the result is chart_14, Scenario Comparison. A view of operating metrics needs more than one tab, combining figures from the Income Statement and the Cash Flow tabs into chart_13. The equity-research initiating-coverage skill in the `anthropics/financial-services` repository sets out both of these data origins in Task 4, its chart generation workflow.